**`programs.cyber.tiers`**

`programs.cyber.tiers` is a map on a Claude API user profile (beta `BetaUserProfile`) of the tiers in Anthropic's Cyber Verification Program. The keys are `a` for Specialized Access, `b` for Red Team Access and `c` for Defense Access. No tier implies another, so code should read the tier it needs. Anthropic may add tiers, and an unrecognized key should be ignored. The `programs` object is present when the request sends no user-profiles beta header.

```json
{
  "tiers": {
    "a": { "status": "inactive" },
    "b": { "status": "inactive" },
    "c": { "status": "inactive" }
  }
}
```